**Q: New here. When did the Anthropic Python SDK start accepting images and PDFs? And can I point to them by link, or was that always possible?**

Links came last. The Anthropic Python SDK gained these inputs in three steps. Version 0.17.0 (2024-03-04) added support for image inputs in messages. Version 0.38.0 (2024-11-01) added PDF support. Version 0.48.0 (2025-02-27) then added URL source blocks, which let an image or a PDF be referenced by its URL. A project on a release between 0.38.0 and 0.47.0 has image and PDF support but lacks URL source blocks, so referencing either file type by URL calls for 0.48.0 or newer.